**Q: I just turned on agent teams in Claude Code and have about 15 separate jobs that don't depend on each other. Should I ask for 15 teammates, one per job?**

No. For 15 independent tasks, 3 teammates is a good starting point. Agent teams are an experimental Claude Code feature, disabled by default and enabled with `CLAUDE_CODE_EXPERIMENTAL_AGENT_TEAMS=1`, in which a lead session assigns tasks to teammates. Each teammate is a separate Claude Code instance with its own context window.

The general recommendation is to begin with 3-5 teammates for most workflows. That range balances parallel work with coordination that stays manageable. One teammate per job would raise token use, since each teammate consumes tokens independently, and it would add communication and coordination overhead.